**Q: Is Claude Mythos 5 the newest Mythos? If not, where do I find out what changes when upgrading?**

Claude Mythos 5.2 is the current Mythos model, and Claude Mythos 5 (`claude-mythos-5`) is an earlier one. Anthropic publishes a migration guide that covers what changes in a move from Claude Mythos 5 to Claude Mythos 5.2:

https://platform.claude.com/docs/en/models/fable-5-2/migration-guide#migrating-from-claude-mythos-5-to-claude-mythos-5-2

One difference that affects cost is prompt caching: a cache read is billed at 2.5% of the base input price on Claude Mythos 5.2, against 10% on Claude Mythos 5. The older model is still active for verified organizations, with retirement no sooner than June 9, 2027.